Unintended patterns are a pitfall of few-shot prompting, the technique of guiding Claude with examples in the prompt. When the examples are too similar, current Claude models, including Claude 4.6 and later models and Claude Haiku 4.5, can pick up a pattern the developer never meant to teach. The safeguard is variety: the examples should differ enough from one another, and the set should cover edge cases.